**Credentials that never enter the sandbox**

Credentials can be kept out of an agent's sandbox entirely when a firewall injects them at the network boundary. In this arrangement, Claude Managed Agents looks after the model, tools and session state. The firewall is part of Vercel Sandbox, one of the supported options Anthropic listed on May 19, 2026 and described as offering millisecond startup time along with VM security, VPC peering and bring your own cloud.